**A session setting that lets commands past a watch's limits**

A rule, hook, plugin, or the sandbox in a Claude Code session can allow certain commands that the limits on a `/ship` or `/steward` watch would otherwise stop. A watch is the follow-up work that Claude does on your pull request. If you want time to think, end it with `/steward stop`, then review your rules in your settings files or through `/permissions` in a terminal session. The warning for this situation begins `In this session there's a way around` and continues with `the watch's limits`, `these limits`, or `my limits`, and the responsible setting is named right after it.